If a shell script reading Claude Managed Agents session events (beta) through Anthropic's `ant` CLI exits before the work looks finished, the session may be waiting for a person, for instance to approve a tool call. A loop that breaks on the first `session.status_idle` or on `session.status_terminated` treats this pause as a stopping point, even when the idle carries `stop_reason.type: requires_action`. To allow or deny the waiting call, attach a terminal to the session with the `connect` subcommand:

```sh
ant beta:sessions connect sesn_011CZkZAtmR3yMPDzynEDxu7
```